**Choosing a sign-in route for Vertex in Claude Desktop on 3P**

An administrator connecting Claude Desktop on 3P (the third-party deployment of the desktop app) to Google Cloud's Vertex AI has two interactive sign-in routes, and the deciding question is which identity users should present.

*Users sign in with a Google identity.* Set `inferenceVertexOAuthClientId`, shown in the app as "Google OAuth client ID". This string key, available since 1.2581.0, takes the ID of a Desktop-app OAuth client and turns on Sign in with Google instead of a credentials file. The companion string key `inferenceVertexOAuthLoginHint` ("Google OAuth login hint", since 1.12603.0) pre-fills Google's account chooser and forwards the user to the organization's federated identity provider (IdP). Wherever `{username}` appears in the hint, the OS login name replaces it.

*Users sign in at the organization's own IdP.* Set `inferenceVertexWorkforceAudience` ("Workforce Identity audience", a string, since 1.10628.0) to the workforce-pool provider audience. Once it has a value, sign-in runs through your IdP plus a GCP STS exchange rather than a Google identity. The IdP itself is described in `inferenceVertexWorkforceOidc` ("Workforce Identity IdP (OIDC)", an object, also since 1.10628.0). Users authenticate at that OpenID Connect provider, and the app trades the resulting ID token at GCP STS. The object has nine attributes, of which only `clientId` is marked required: the OAuth client ID of the desktop app registration at the IdP, which is a public client using PKCE.

The client ID, the audience and the OIDC object are all labeled consent required. If a bootstrap server (a server that returns configuration to the app) delivers them, the user has to approve them first, unless machine-scoped device management set that server's address; `trustBootstrapDelivery` overrides that default.